**I'm new to this. Does Claude's browser toolset deal with more than one tab, or is it a single page?**

It has members for tabs. The browser toolset of the Claude Messages API is declared with one `tools` entry of type `browser_toolset_20260801`, and that entry stands for a family of members. Among them are `navigate` and four tab members: `new_tab`, `close_tab`, `list_tabs` and `switch_tab`.

All five can be overridden individually. The entry's `configs` object is keyed by member name, so settings for `switch_tab` go under `configs.switch_tab`, settings for `navigate` go under `configs.navigate`, and so on. You only add keys for the members you want to change, since a member with no key in `configs` uses its defaults.